A financial analyst lets claude-fable-5 request close-ups of dense charts. His homemade cropper has two faults: the crops land off target, and they come back so small that labels stay unreadable.

The Claude Cookbook zoom tool solves both with `resized_size()`, the Python function from Anthropic's vision coordinates guide that computes the size Claude resizes an image to. The tool uses it twice:

1. **Before uploading**, to resize the image shown to Claude, so zoom coordinates map 1:1 onto the image he holds.
2. **When zooming**, to scale the cropped region up to the largest size within the image budget, so every element covers as many 28×28-pixel patches as possible.

```python
target = resized_size(image.width, image.height)  # before uploading

def zoom_size(width: int, height: int) -> tuple[int, int]:  # when zooming
    return resized_size(width * 10_000, height * 10_000)
```

The multiplication pushes the crop's size far past the limits, so the search comes back down to the largest aspect-preserving size that fits.